**Q: Is there any way to send someone a conversation from one of my Claude projects, and do I need a particular plan for it?**

Yes, as a beta feature. On November 13, 2026, the Claude changelog announced that you can share a thread, meaning a conversation inside a project, by link. The announcement covers threads from a personal project, and it lists sharing as in beta on the Pro and Max plans. A Pro or Max subscriber with a useful thread in a personal project can therefore share it by link. The person who receives that link has to be signed in to open it and gets read-only access to the thread.